**How a message thread continue request begins**

A continue request in a message thread (beta, Claude Messages API) carries only the messages that the server-held conversation lacks. The first of them is usually a `user` message: the person's next turn, or the `tool_result` blocks that answer the `tool_use` in the previous response. Claude's previous response is already part of the thread, so leading with it returns an error. The general rule is never to send a message that the thread already has, while still saving Claude's replies in the application's own copy.